# Worked example: an authentication listener for the Zoom Windows Meeting SDK

A Meeting SDK app has to authenticate before it joins any meeting, and according to the Windows guide in the Zoom plugin for Claude (Anthropic's knowledge-work-plugins repository), it does so with a JWT, or JSON Web Token. The outcome reaches the app through an authentication listener, which is a class that derives from `IAuthServiceEvent`.

The central override is `onAuthenticationReturn(AuthResult ret)`. This shortened version of the plugin's example shows how it branches:

```cpp
class MyAuthListener : public IAuthServiceEvent {
public:
    void onAuthenticationReturn(AuthResult ret) override {
        switch (ret) {
        case AUTHRET_SUCCESS:
            g_authenticated = true;
            break;
        case AUTHRET_JWTTOKENWRONG:
            std::cerr << "[AUTH] ERROR: JWT token is invalid" << std::endl;
            break;
        default:
            std::cerr << "[AUTH] ERROR: Unknown error: " << ret << std::endl;
        }
    }
    // remaining overrides omitted here
};
```

`g_authenticated` is a global `bool` that starts as `false`. Suppose the app sent an invalid token: `ret` would be `AUTHRET_JWTTOKENWRONG`, the error line would print, and the flag would stay `false`. The full example has three more error cases: `AUTHRET_KEYORSECRETEMPTY` for an empty SDK key or secret, `AUTHRET_OVERTIME` for an authentication timeout, and `AUTHRET_NETWORKISSUE` for a network connection issue.

Five other methods are overridden in the full class. `onLoginReturnWithReason` has an empty body because JWT authentication does not use it. `onLogout`, `onZoomIdentityExpired` and `onZoomAuthIdentityExpired` each print a log line. `onNotificationServiceStatus` is compiled only under `#if defined(WIN32)`.